Imagine a writing app in which many end customers send work to Claude over the Messages API, and the developer wants each request attributed to the customer behind it. That takes code changes: creating user profiles and attributing the requests. The `claude-api` skill bundled with the latest Claude Code version can make those changes when the developer types `/claude-api user-profiles`.